The `usage` object of a Claude Messages API response reports web fetch activity alongside token counts. After one fetch, an example response closes with these fields:

```json
{
  "usage": {
    "input_tokens": 25039,
    "output_tokens": 931,
    "server_tool_use": {
      "web_fetch_requests": 1
    }
  },
  "stop_reason": "end_turn"
}
```

Here `server_tool_use` sits next to `input_tokens` and `output_tokens`, and `web_fetch_requests` is `1`. The `stop_reason` is `end_turn` in this example, where Claude completed its analysis of the fetched article.